Freeing finance and fund specialists for work that needs their judgment was the stated result of agents that Morgan Stanley built with Anthropic. Those agents trace information and look into exceptions on the specialists' behalf. Anthropic described the collaboration on December 18, 2026, in an article titled "Morgan Stanley works with Claude to investigate financial differences and help fund administration."